The `storage_not_ready` error carries status 503 and can show up on Messages API requests once a workspace has received a bucket for Enterprise Frontier Safeguards (EFS) on Claude Platform. The fix is to send the request again in a minute. A platform should also verify the setup before it sends real traffic to that workspace.